**Email recipients** lists in the Claude Console decide who is told when spending stops requests on Claude Platform on AWS. The organization's list is notified about the usage tier's cap, together with the address used at AWS Marketplace sign-up, and it alone is notified about an organization spend limit. For a workspace spend limit, the notice goes to the workspace's list, or the organization's if the workspace has none, plus the sign-up address. Role-based recipients, such as all admins, aren't available.